Running on AWS does not by itself settle which string selects Claude Fable 5, because three AWS-related platforms name the model differently. A request through Amazon Bedrock (bedrock-runtime) uses `global.anthropic.claude-fable-5`. One through Amazon Bedrock uses `anthropic.claude-fable-5`. On Claude Platform on AWS, the plain form applies:

```
claude-fable-5
```

That same plain ID also works for Claude Fable 5 on the Claude API, on Microsoft Foundry, and on Claude Models on Google Cloud, whether Google managed or Anthropic managed.